**Zoom `user.updated` over WebSockets: can I see the previous value?**

The example payload includes it. The WebSockets event reference in the Zoom plugin, a partner-built Claude plugin in Anthropic's knowledge-work-plugins repository, shows `payload.old_object` next to `payload.object`. The `object` field holds the user's current values, and `old_object` holds the earlier value of the field that changed. In this sample the `last_name` went from "Smith" to "Smith-Jones":

```json
{
  "event": "user.updated",
  "payload": {
    "account_id": "abcD3ojkdbjfg",
    "object": {
      "id": "user789",
      "first_name": "Jane",
      "last_name": "Smith-Jones"
    },
    "old_object": {
      "last_name": "Smith"
    }
  }
}
```

Here `old_object` contains only `last_name`, while the unchanged `id` and `first_name` appear only under `object`.